**If I route requests by intent, do all the branches of my Claude support chatbot share one prompt and one tool list?**

They don't. Each specialized conversation comes with its own set of tools and its own system prompts. The structure is a decision tree: a customer query goes through the intent classifier, and the tree then sends it to the specialized conversation that fits. In a car insurance assistant, for instance, a branch for quotes could hold the quote tool and prompts about quoting, while a branch for product questions could carry different prompts and tools. This design is meant for chatbots that handle incredibly varied tasks, and it needs an additional call to Claude that can increase latency.